Before a Claude connector's tool handles a file, its server has to learn whether the current call supports uploads, downloads or neither. In Python with `mcp` 2.3.0, Anthropic's upload sample ends up with an empty declaration in two cases: the call uses an MCP revision older than 2026-07-28, or its file settings contain a `"revision"` key, which the sample server doesn't know. In all other cases, the declaration comes from this path, which belongs to an experimental extension that may have breaking changes:

```python
ctx.meta["io.modelcontextprotocol/clientCapabilities"]["extensions"]["io.modelcontextprotocol/files"]
```

The version check that guards the lookup is `ctx.protocol_version >= "2026-07-28"`.